Four years of cash flow were rebuilt by one user in a single conversation, with no spreadsheet opened. In the same exchange he identified tax credits, categorized grants and received a detailed breakdown of his expenses. Allison Pianpanya, Staff Product Marketing Manager for Qonto's AI Lab, reported the example in Anthropic's case study, and the tool involved was the analyst agent in the Qonto app.